A podcast show-notes generator seems to be reusing its cached prompt less than expected. The developer finds an old internal snippet that investigates this with a beta header and wonders whether it is still the right approach.

The feature is cache diagnostics, and it left beta on the Claude API on September 23, 2026. From that date the `cache-diagnosis-2026-04-07` beta header was no longer required. Opting in means including the `diagnostics` object on a Messages request.

New code should therefore add the `diagnostics` object and skip the header. Any older job that still sends `cache-diagnosis-2026-04-07` can be left alone, since such requests work as before. The same release made `POST /v1/messages` responses always include a `diagnostics` field, which is `null` when the request did not include the object.